A support engineer for a remote music-lesson site keeps hearing from students whose browsers cannot share a screen. He would like the page to find this out before the video library starts up.

The Zoom Video SDK for Web has two calls for this. `ZoomVideo.checkSystemRequirements()` checks browser compatibility before init and returns `audio`, `video` and `screen` values. `ZoomVideo.checkFeatureRequirements()` checks feature support and returns two values, `supportFeatures` and `unSupportFeatures`.

```javascript
const compatibility = ZoomVideo.checkSystemRequirements();
console.log('Audio:', compatibility.audio);
console.log('Video:', compatibility.video);
console.log('Screen:', compatibility.screen);

const features = ZoomVideo.checkFeatureRequirements();
console.log('Supported:', features.supportFeatures);
console.log('Unsupported:', features.unSupportFeatures);
```

The `screen` value from the first call is the one that concerns his students. The spelling `unSupportFeatures`, with a capital S, is exact.